**Q: Is there a way to stop Claude from reading files we've labeled in Microsoft Purview, or is that still only in preview?**

There is, and it has reached general availability. Anthropic announced in the Claude changelog that sensitivity label blocking became generally available on the Claude Enterprise plan. The feature blocks files and email according to their Microsoft Purview sensitivity label: your organization picks the labels to block, and Claude won't read content carrying them in the Microsoft 365 connector or in Claude for Word, Excel, PowerPoint, and Outlook. Anthropic says the blocking works on a best-effort basis, so it isn't a guarantee that every labeled item is excluded. The announcement lists Enterprise as the account type.